Some files in a project's folder need a manual copy when a user moves Claude Desktop on third-party (3P) to another device by export and import. These are files that the folder reaches only through a link. The user copies the target files to the new device personally, and the export's last screen may show other items in this situation. The reason is that an export doesn't move symbolic links.